**Sumsub workflows without the Dashboard**

Sumsub's listing in the Claude marketplace names four tasks that users can carry out in Claude "without clicking through the Dashboard." They can triage their review queue by risk, assemble due-diligence dossiers, investigate suspicious activity and draft regulatory reports. The Dashboard in question is Sumsub's own, and the integration depends on a connection to the user's Sumsub account.